A colleague reviewing the eval of an email-triage tool messages its developer to ask what one abbreviated score name means. The developer has been explaining it by hand to each new reader.

The full report viewer in the claude-api skill's `/claude-api build-eval` workflow has a metric panel above the Eval table, and that panel should read cleanly without explanation. A metric id is the key that names a score in the runner script's `grade` output, which has the form `{metric_id: number}`. When an id is cryptic, the metric needs a `label`.

Rendering problems of this kind are fixed in `_state.json` or in the runner's `grade` output. The developer adds the `label`, then rebuilds by running `build-report.mjs` with Node against `.claude/hillclimb/<flow>/`, where `<flow>` names the eval, and rereads the panel in the new `report.html`.